The Breezing connector, which links Claude to the crypto accounting software Breezing, never deletes records. It does let Claude change data, for example by categorizing transactions, creating rules or locking closed periods, but deletion is not among its actions. As the Claude marketplace listing puts it, "Destructive actions stay in the Breezing dashboard."